A catering company's forecast looked healthy, but staff had been buying ingredients on company cards that nobody had yet entered in the books. According to the cash-flow-snapshot skill in Anthropic's small-business plugin, this is the most common reason a cash forecast is quietly wrong: card spend that has been made but not yet coded. The skill has Claude pull outstanding card transactions and unsubmitted expenses from Ramp and add them as a known outflow even where no ledger entry exists yet. Claude also says what was added and where it came from, as in the skill's example:

```
Outflows include USD 4,180 in card spend from Ramp that hasn't hit QuickBooks
yet. Without it this forecast would be about USD 4k optimistic.
```

The skill calls that sentence often the single most useful line in the output.